**The completeness check in earnings-preview-single**

The earnings-preview-single skill, in the S&P Global plugin of Anthropic's financial-services repository, tells Claude to run a completeness check before finalizing its HTML earnings report. Claude scans for four problems and fixes each one:

- a number in the report body not wrapped in `<a href="#ref-N" class="data-ref">`
- an appendix row whose Source & Derivation entry is a bare label such as "S&P Capital IQ" with no function call detail
- a calculated value whose formula lacks hyperlinked components
- a claim from a Kensho Grounding search that lacks a source URL